Only two upload outcomes get logged by Inference hooks file checks, which are in beta for Claude Enterprise: the AI security server denied the file, or the file was let through since no verdict could be obtained. Beyond noting that a file was involved, the entry holds no data about it. Size refusals go unrecorded, as do refusals that came with no verdict. The same is true of a file that goes ahead when Anthropic is unable to read whether your organization may use Inference hooks. The two logged outcomes appear in the Activity Feed.